Load tests for a dating app's icebreaker generator were eating into the rate limits that live traffic depends on, and the test spending was mixed in with production's. The tests get Claude API tokens by exchanging a JWT from the app's identity provider.

That exchange is Workload Identity Federation, and the `workspace_id` on the federation rule names the workspace whose quota, billing and rate limits apply to tokens minted under that rule. Giving the load tests their own rule that points to a testing workspace separates the usage:

```json
{
  "name": "icebreaker-load-test",
  "workspace_id": "wrkspc_..."
}
```

Two conditions apply. The workspace must be in the same organization, and the rule's target service account must be a member of that workspace. On create, `workspace_id` is required unless `applies_to_all_workspaces` is true.